A ticketing startup has one function that runs SQL against its sales database. The team wants Claude to call it from a script and total the rows itself, instead of reading thousands of them in the conversation.

Programmatic tool calling on the Claude API does this, and it is set up in the `tools` array. One entry is the code execution tool, version `code_execution_20260120` or later, which gives Claude a container to run code in. The other is your custom tool, with `allowed_callers` guiding Claude to call it from that code. Saying in the `description` that the tool returns JSON helps Claude process the output in code. In Python:

```python
tools = [
    {"type": "code_execution_20260120", "name": "code_execution"},
    {
        "name": "query_database",
        "description": "Execute a SQL query against the sales database. Returns a list of rows as JSON objects.",
        "input_schema": {
            "type": "object",
            "properties": {
                "sql": {"type": "string", "description": "SQL query to execute"}
            },
            "required": ["sql"],
        },
        "allowed_callers": ["code_execution_20260120"],
    },
]
```